**Q: I'm a solo litigator and my partner works in a company's legal department. Would the Claude for Legal litigation plugin help either of us, or is it built for only one kind of practice?**

It covers both of you. The `litigation-legal` plugin in Anthropic's Claude for Legal repository (anthropics/claude-for-legal) works two surfaces. For your partner, the in-house/portfolio side handles matter intake, portfolio status, legal holds, outside counsel status and demands. For you, the firm/solo side handles chronology building, claim charts for both patent and civil matters, deposition prep, privilege log review and brief drafting. As with every Claude for Legal plugin, its output is a draft for attorney review, and the reviewing lawyer takes professional responsibility for the work product.